**`bypass_permissions_disabled` removed from `ExitReason`**

`bypass_permissions_disabled` was a value of the `ExitReason` type in the Claude Agent SDK for TypeScript until version 0.3.234 removed it. The value was unused and had never been emitted, so runtime behavior was unaffected. The removal matters at compile time: TypeScript code with an explicit `case` branch for the value, like the one below, gets a compile error on upgrade.

```ts
case 'bypass_permissions_disabled':
```